To find the moment a traffic spike began, an airline's operations developer has a tool that pulls minute-by-minute Claude token counts for a full week and gives only a start time. She is porting it from the legacy Claude Enterprise reports.

The legacy `usage_report` and `cost_report` allowed that pattern: `ending_at` is optional with `bucket_width`, and `1m` buckets can span up to 31 days. The Usage and Cost Analytics API (beta) is stricter on both points. `ending_at` is required whenever `time_bucket_width` is set, and one-minute buckets cover at most 24 hours per request.

Her week therefore becomes seven requests, each with an explicit end. One day in the Python SDK looks like this:

```python
client = anthropic.Anthropic()

rows = client.beta.organization.analytics.usage.list(
    starting_at="2026-09-01T00:00:00Z",
    ending_at="2026-09-02T00:00:00Z",
    time_bucket_width="1m",
    limit=1000,
)
```